A warehouse stock assistant has a small dispatcher function: it checks why the model stopped, runs an inventory lookup if the model asked for one, and otherwise shows the text to the clerk. The function was written against the OpenAI Python SDK, and its author expects to rewrite it before trialling Claude.

For a trial, the rewrite can wait. The Claude API's OpenAI SDK compatibility layer accepts calls from an official OpenAI SDK at `https://api.anthropic.com/v1/`, and five fields inside each choice are fully supported:

- `choices[].finish_reason`
- `choices[].index`
- `choices[].message.role`
- `choices[].message.content`
- `choices[].message.tool_calls`

The dispatcher can keep reading `finish_reason` for the stop cause, `tool_calls` for requested lookups and `content` for the clerk's answer. All of them sit on `response.choices[0]`, since the array always holds one entry. The layer is primarily intended for testing and is not considered production-ready for most use cases.